**The `name` and `description` fields**

`name` and `description` are frontmatter fields of a Claude Code skill written in the `skills/<name>/SKILL.md` layout. As documented by the example-command skill in Anthropic's example-plugin, `name` is the skill identifier and matches the directory name, while `description` is the short description shown in /help. That skill sits in the directory `skills/example-command/`, and its frontmatter begins accordingly:

```yaml
name: example-command
description: An example user-invoked skill that demonstrates frontmatter options and the skills/<name>/SKILL.md layout
```